**Avoiding the same idea on the third try**

A marketing manager at a cycling shop has asked for several rounds of a product page and worries that each new round will circle back to a layout she already rejected.

The frontend-design skill in Anthropic's claude-plugins-official repository has a suggestion for this. It observes that human creatives have memory and always try to do something new. It therefore suggests that Claude quickly jot down notes about what it has tried, because those notes can help in future passes.

The suggestion comes with a condition: it applies if Claude has a space to write such notes. Where that space exists, a brief record of earlier attempts on the cycling page gives a later pass something to check before proposing the next direction.